A knitting-pattern assistant stores its chats in two tables, one for visible messages and one for settings changes. When it reassembles a request, the entry that lowered Claude's effort sometimes lands a few turns away from where it was first sent, and sometimes gets dropped.

That entry is a per-message effort change, a beta Claude API feature sent with the `mid-conversation-output-config-2026-07-01` header:

```json
{"role": "system", "content": [], "output_config": {"effort": "low"}}
```

Its position has to be stable. Add it after everything already sent, and keep it at that same spot on all later requests. On models with preserved thinking, moving the message, removing it or inserting it earlier invalidates the thinking blocks that come after it, and `prefix_mismatch_behavior` determines how the API handles those blocks. The app should save the entry in sequence with the other messages and make any further change by appending a new one.